**Setting `eager_input_streaming` to `true` should be enough to get live tool arguments from the Claude API, shouldn't it? Or did I miss a step?**

The field is one of two requirements. Fine-grained tool streaming, which sends a tool's input to your client as Claude writes it, also needs streaming enabled on the request itself. In Anthropic's Python SDK, you can do that with `client.messages.stream(...)`.

The field works per tool, so check that every user-defined tool whose input you want unbuffered carries it:

```python
{
    "name": "make_file",
    "description": "Write text to a file",
    "eager_input_streaming": True,
    "input_schema": {...},
}
```

Expect one side effect once both pieces are in place. The server no longer validates this input as JSON before sending it, so what your client receives may be partial or invalid JSON.